A DevOps troubleshooting agent runs `env` to inspect a misconfigured service, and its developer spots his Anthropic API key in the captured output. He removes the variable for child processes, but his shell startup file exports it again.

Anthropic's orchestration mode example for the Claude API covers both routes in its local handler for the `bash_20250124` tool. Each command is launched as `env -u ANTHROPIC_API_KEY -u ANTHROPIC_AUTH_TOKEN bash --norc -c <command>`. In Python:

```python
without_keys = ["env", "-u", "ANTHROPIC_API_KEY", "-u", "ANTHROPIC_AUTH_TOKEN"]
proc = subprocess.run(
    [*without_keys, "bash", "--norc", "-c", command],
    cwd=WORK_DIR,
    capture_output=True,
    text=True,
    errors="replace",
    timeout=BASH_TIMEOUT_SECONDS,
)
```

`WORK_DIR` is the working directory and `BASH_TIMEOUT_SECONDS` is 60. The two `-u` options unset the credentials, and `--norc` skips `~/.bashrc`, which could export them again. The handler still has no sandbox, and commands keep the launching process's permissions.